A technical writer is preparing a reading list for colleagues who are about to study some example scripts for long agent sessions. She wants to cite where the ideas were first written up, with dates.

The scripts are in the GitHub repository anthropics/cwc-long-running-agents, and its README traces the patterns to two Anthropic engineering posts. The earlier one is "Effective Harnesses for Long-Running Agents" from Nov 2025, at https://www.anthropic.com/engineering/effective-harnesses-for-long-running-agents. The later one is "Harness Design for Long-Running Application Development" from Mar 2026, at https://www.anthropic.com/engineering/harness-design-long-running-apps. She can list the two posts as the origin of the patterns and the repository as the place where they appear as short, readable hooks and a subagent.